**Memo to a product lead: what "always keep the last six turns" costs on Sonnet 5.5**

You asked that the tutoring assistant always replay its six most recent turns word for word after the client shortens a conversation. Sonnet 5.5 has preserved thinking, so the Claude API checks each replayed `thinking` block against the history that came before it, and a client-side summary changes that history.

With a verbatim tail, the retained turns can keep their text and tool calls, but their `thinking` and `redacted_thinking` blocks have to go. Engineering implements this as a fixed rule over the stored compacted transcript: any assistant turn older than the compaction boundary is sent without thinking. A fixed rule means later requests, including those after a restart, send identical bytes.

The cost recurs. A rolling keep-last-N scheme pays for that strip at every compaction. We can measure it against `drop_block`, the setting under which the API drops the mismatched reasoning and keeps serving.

Two alternatives deserve a look:

- **Simple compaction**, the recommended client-side shape. The next request holds one summary message and the new user turn, with nothing older replayed. The summary is a plain user message, so no thinking remains to be rejected. Summarizing only the last six turns and discarding the rest also counts, provided nothing older than the summary goes out verbatim.
- **The `compact-2026-09-04` beta** (on-demand compaction), which offers an append-only form for keep-tail and background compaction. The Compaction and preserved thinking page names its models and platforms, and we need to confirm availability before planning around it.

A second beta, `inline-tools-2026-09-15`, covers tools learned mid-session, same-name tool changes and connectors that re-list. It needs its own availability check.